A customer's admin grants access on the strength of what they are told about a connector. If the plant later finds that the connector reached further than it expected, it loses trust in the next request for one. For that reason, the timing of disclosure matters: the reach of a connector is to be spelled out in plain terms ahead of its creation. The instruction comes from the credentials guidance of the custom-connector skill in Claude for Manufacturing, Anthropic's plugin for plant work.